A solar installer's engineering agent impressed everyone by checking its own array-sizing calculations on a complicated warehouse roof. Then someone asked it to update a supplier's phone number, and it read several unrelated files and weighed the matter first.

Both behaviors trace to effort, the Claude Fable 5 setting that trades intelligence, latency and cost. At higher effort, Claude Fable 5 often produces excellent verification behavior, sophisticated reasoning and the most rigorous output. That is the benefit the roof calculation received. The pitfall appears on routine work, where Claude Fable 5 at higher effort can gather context and deliberate beyond what the task needs.

The developer can split the work by type. Array sizing keeps `high`, the default for most tasks, or `xhigh` if it ranks among the most capability-sensitive workloads. Contact updates are routine, so they move to `medium` or `low`.